**Q: Is `medium` effort just `medium` effort, whichever Sonnet I call? I was going to copy our config over from Claude Sonnet 5.**

Don't copy it. The effort levels on Claude Sonnet 5.5 have been recalibrated, so a level with the same name yields a different amount of thinking than it did on Claude Sonnet 5.

This matters because effort is the main control over how much Claude Sonnet 5.5 thinks, and the amount of thinking affects quality, latency, and cost. A setting that balanced those three well on the older model may land somewhere else now. Run a fresh sweep: put your own evals through the effort levels on Claude Sonnet 5.5 and choose from those results.